**What Claude Code does with users' mods when policy can't be checked**

Missing policy information leads to refusal in Claude Code's handling of users' mods, the plugins that run code inside Claude Code. Unreadable managed settings mean that each user's mod is turned away at load time. A tool call that a user's mod approved is rejected when the deny rules for it can't be checked. Both outcomes come from the built-in guard (`sec-default@builtin`), the policy mod loaded before users' mods, and this behavior is called failing closed.